**Running tunnel setup without a token on Docker Compose**

Using your own certificate authority (CA) on a Docker Compose MCP tunnel in Claude Enterprise is a case where setup needs no token. The whole rerun is then `docker compose run --rm -T setup`, issued on the first host in the deployment directory. A CA already present in `data/` is retained. That same directory receives the proxy's server certificate and setup's CA, both written by the setup component.